**Tokens that live longer than an hour**

Yuki runs overnight rendering jobs at an animation studio, and her scheduler signs identity tokens that expire twelve hours after they are issued. She wants Anthropic to accept them.

For workload identity federation on the Claude API, each federation issuer (a trusted identity provider) has a `max_jwt_lifetime_seconds` setting. It is the maximum allowed spread between an assertion's `iat` (issued at) and `exp` (expiry) claims. The default is 3600 seconds, one hour, so her tokens exceed it. The allowed range is 1 to 176400 seconds, which is up to 49 hours.

Yuki sets twelve hours in her request to `POST /v1/organizations/federation_issuers`:

```json
{
  "issuer_url": "https://scheduler.example.com",
  "name": "render-farm",
  "max_jwt_lifetime_seconds": 43200
}
```

She also checks the scheduler's output, because assertions must carry both `iat` and `exp`, and one with a missing `iat` is rejected.